# Paths You Choose and Names You Receive

File handling in Claude Managed Agents involves two kinds of strings: paths that your TypeScript code picks, and filenames that come back in a file listing. They deserve different treatment.

On the way in, you pick everything. A local file is uploaded first, and the session then mounts it at a `mount_path` through its `resources` array:

```typescript
import fs from "fs";

const file = await client.beta.files.upload({
  file: fs.createReadStream("data.csv"),
});

const session = await client.beta.sessions.create({
  agent: { type: "agent", id: agent.id, version: agent.version },
  environment_id: environment.id,
  async_tools: { type: "enabled" },
  resources: [{ type: "file", file_id: file.id, mount_path: "/data.csv" }],
});
```

On the way out, each listed file has a `filename`, and that value is untrusted. It must never become a filesystem path. The safe approach builds the destination from IDs: a directory per session and a file named after `f.id`. The filename appears only in a log line.

```typescript
const outDir = `session_files/${session.id}`;
fs.mkdirSync(outDir, { recursive: true });

const files = await client.beta.files.list({
  scope_id: session.id,
  betas: ["managed-agents-2026-04-01"],
});
for (const f of files.data) {
  if (!f.downloadable) continue;
  const resp = await client.beta.files.download(f.id);
  const buffer = Buffer.from(await resp.arrayBuffer());
  const outPath = `${outDir}/${f.id}`;
  fs.writeFileSync(outPath, buffer);
  console.log(`Saved ${f.filename} to ${outPath}`);
}
```

Two lines in the loop need explanation. The `downloadable` check exists because the listing combines what the agent produced with what you mounted, so a mounted input like `data.csv` sits in `files.data` beside the outputs. The `Buffer.from(await resp.arrayBuffer())` line exists because `client.beta.files.download` returns a response object. Its bytes have to be read out before `fs.writeFileSync` can put them on disk.